`apiKey()` on the `AnthropicOkHttpClient` builder sets the Claude API key manually in the Anthropic Java SDK. It is the alternative to loading the key from the `ANTHROPIC_API_KEY` environment variable or the `anthropic.apiKey` system property. Start with `AnthropicOkHttpClient.builder()`, pass the key as a string, and call `build()` to get an `AnthropicClient`:

```java
AnthropicClient client = AnthropicOkHttpClient.builder()
    .apiKey("my-anthropic-api-key")
    .build();
```